**Updating an existing MCP group charter**

When a Model Context Protocol (MCP) working group or interest group needs to revise its charter after the initial submission, for example to update its scope or leadership, two things are expected. The revision is recorded as a new row in the charter's Changelog, and it goes through the MCP procedure for such changes, which is named "Amending or retiring a group".